Built-in memory for Claude Managed Agents is a feature that Anthropic announced and released in public beta on the Claude Platform. It lets agents learn from every session, so what an agent works out in one session can carry into later ones. Anthropic's announcement was titled "Built-in memory for Claude Managed Agents" and described the release stage as public beta.